After a trial week, the maker of a carpentry cut-list app decides to return Claude Sonnet 4.6 to a set number of reasoning tokens, but the old code was overwritten.

The trial used adaptive thinking: `thinking={"type": "adaptive"}` with `output_config={"effort": "high"}`. The earlier mode is extended thinking, which is deprecated on Claude Sonnet 4.6 and Claude Opus 4.6 but still works. In the Python SDK, the rolled-back request is:

```python
client = anthropic.Anthropic()

prompt = "Plan cuts for six 30-inch shelves from 8-foot boards."

response = client.messages.create(
    model="claude-sonnet-4-6",
    max_tokens=16000,
    thinking={"type": "enabled", "budget_tokens": 10000},
    messages=[{"role": "user", "content": prompt}],
)

for block in response.content:
    if block.type == "text":
        print(block.text)
```

Apply the switch between turns. It costs one prompt cache miss, on the next request, because thinking settings are part of the cached prompt. The same `thinking` value sent to a Claude 4.7 or later model returns a 400 error.